Giving coworkers access to a private Claude project and its knowledge base doesn't expose your conversations, which remain private until you decide to share them. People from your organization can be invited one at a time by name or email address, or in bulk from a copied list of email addresses, and you then choose a permission level. All of this happens after clicking "Share" next to the project name, with the list pasted into the Add people or groups field. It works for classic projects on Team and Enterprise plans where sharing is enabled.